A developer reviewing agent transcripts might wish for shorter confirmations, less introductory text, and tool calls that are both fewer in number and more consolidated. On the Claude API, that whole group of behaviors is the expected result of moving one setting toward token efficiency and away from thoroughness. The setting is effort, and the change is to lower the value sent in `output_config: {effort: ...}` on a model that supports the parameter.